**Q: We run several workspaces and I'm new to Anthropic's MCP tunnels. Which workspace does a tunnel end up in, and can any organization just start using them?**

The workspace comes from your credential. An MCP tunnel, which lets Anthropic reach MCP servers inside a private network, belongs to the workspace of the workload identity federation token that you use. The `anthropic_beta_tunnel` data source in the Anthropic Terraform provider has no workspace argument; its only arguments are `tunnel_id` and `betas`.

As for availability, not every organization can use them. Tunnels work only for organizations that Anthropic has enabled. A token with the right scope (`workspace:manage_tunnels` or `org:admin`) is needed as well, but it does not replace that enablement.